**Plugin versions in the Claude API**

A Plugin managed through the Claude API's organization endpoints holds one or more stored versions, and one of them is the version served to members. Several endpoints under `/v1/organizations/plugins/{plugin_id}` act on that history.

New versions arrive through Create Plugin Version, which works on organization-owned Plugins and takes an upload of the new version's files:

```
POST /v1/organizations/plugins/{plugin_id}/versions
```

The upload becomes the served version unless the Plugin's served version has been pinned. Pinning happens when Update Plugin (`POST /v1/organizations/plugins/{plugin_id}`) changes which stored version is served, for example in a rollback. Later uploads through the API are then stored but do not change what is served.

Three read endpoints expose the history:

```
GET /v1/organizations/plugins/{plugin_id}/versions
GET /v1/organizations/plugins/{plugin_id}/versions/{version}
GET /v1/organizations/plugins/{plugin_id}/versions/{version}/content
```

List Plugin Versions, the first, returns versions newest first. Get Plugin Version, the second, retrieves a single version by its ID, or the Plugin's newest version. Download Plugin Version Archive, the third, returns that version's `.zip` archive exactly as stored. When the Plugin comes from a member's personal plugin marketplace, the download can be recorded on the Compliance API activity feed.

The history ends with `DELETE /v1/organizations/plugins/{plugin_id}`, which permanently removes the Plugin and every version it holds, just as an administrator's deletion in claude.ai does. It accepts Plugins owned by the organization or by a member, even a member who has since left. Anthropic's documentation cautions against deleting a Plugin merely because your pipeline did not create it, since a member or an administrator might have added it in claude.ai.